**Decision guide: whether to add CMS Coverage to Claude**

Three checks help a user decide whether to connect the CMS Coverage Connector, which appears in the Claude marketplace under the title "CMS Coverage" with an "Add to Claude" link.

**1. Are the license terms acceptable?** Connecting to the connector's server counts as agreeing to abide by any applicable agreements, so this question is best settled before the connection is made. Data that the server returns may fall under license agreements set by third parties. Among those agreements are the ones published at https://api.coverage.cms.gov/v1/metadata/license-agreement/, which a prospective user can read first.

**2. Does the subject matter fit?** What the connector opens to Claude is the CMS Coverage Database, and specifically its coverage policies for Medicare Part B. These include National Coverage Determinations (NCDs) and Local Coverage Determinations (LCDs). Someone who wants Claude to work with Part B coverage policy at either the national or the local level is within the connector's described scope.

**3. Does the tool set match the task?** The connector supplies Claude with eight tools. In alphabetical order, they are:

1. `get_contractors`
2. `get_ncd`
3. `sad_exclusion_list`
4. `search_articles`
5. `search_lcds`
6. `search_nca_cals`
7. `search_ncds`
8. `whats_new_national`

A user whose questions concern Medicare Part B coverage policies, who finds the eight tools suited to the work, and who is prepared to follow the third-party agreements that apply has met all three checks. If the agreements are not acceptable, the user should not connect, because the connection itself carries the agreement.